# Code review: a `canUseTool` handler in the TypeScript Claude Agent SDK

The submitted handler answers Claude's approval requests. `askUser` is the application's own prompt helper.

```typescript
import type { CanUseTool } from "@anthropic-ai/claude-agent-sdk";

const handleToolRequest: CanUseTool = async (toolName, input, options) => {
  const ok = await askUser(`Run ${input.command}?`);
  if (ok) return { behavior: "allow", updatedInput: input };
  return { behavior: "deny", message: "User denied this action" };
};

const options = { canUseTool: handleToolRequest };
```

**What is correct.** The function uses the `CanUseTool` type from `@anthropic-ai/claude-agent-sdk` and is passed under the `canUseTool` key. Both return shapes are right. With `behavior: "allow"`, the tool executes using `updatedInput`, original or modified. With `behavior: "deny"`, the tool does not run and Claude sees the `message`. The third parameter is unused here. It includes `{ signal: AbortSignal, suggestions?: PermissionUpdate[] }`.

**Problem 1: the prompt assumes `Bash`.** Input fields differ by tool. `Bash` sends `command`, `description` and `timeout`. `Write` sends `file_path` and `content`. `Edit` sends `file_path`, `old_string` and `new_string`. `Read` sends `file_path`, `offset` and `limit`. A user asked about a `Write` call would see no file name, so the prompt should be built per tool.

**Problem 2: `toolName` is ignored.** A name such as `"Bash"` or `"Write"` signals a call that the permission flow has not already approved or denied. `"AskUserQuestion"` signals something different: Claude is asking the user a question, and that case needs its own branch.

**Problem 3: network requests show no host.** When `toolName` is `"SandboxNetworkAccess"`, a sandboxed command needs network access. The prompt should display the `host` field from the input:

```typescript
if (toolName === "SandboxNetworkAccess") {
  console.log(`Host: ${input.host}`);
}
```